The tres-report-advisor skill, in the TRES Finance plugin for Claude Code, names three cost basis reports. Cost Basis Inventory, API type `COST_BASIS_INVENTORY`, shows how acquisitions build the cost basis stack. Cost Basis Stack Per Wallet, API type `COST_BASIS_STACK_PER_ACCOUNT`, lists individual tax lots with their unrealized gains; its report name says wallet while its API type says account. Cost Basis Roll Forward, API type `COST_BASIS_ROLL_FORWARD`, shows cost basis movement from opening to closing.